**Q: Our export files have homegrown column names, and the morning plant pulse seems to skip one of them. How do I find out why, and how do I tell it what the columns mean?**

Check `context.files_not_used` in `pulse_model.json`, where `pulse_compute.py`, the morning-plant-pulse engine in the Claude for Manufacturing plugin, lists any file it cannot place, with the reason. The engine normally recognises files by header. For a plant whose headers it does not recognise, and only for such a plant, the `--manifest` flag takes a JSON file like this:

```json
{"roles": {"<file>": "output"}, "columns": {"output": {"qty_good": "<header>"}}}
```

Breakdown-diagnosis records have their own location: they are YAML or JSON files read from `exports/diagnoses/` unless `--diagnoses` names another folder.